**I'm a bit nervous about a guided workflow building things before I'm ready. When does `/feature-dev` actually begin implementing?**

Only after you approve. Phase 5, Implementation, of the Feature Development Plugin's `/feature-dev` command carries the warning "DO NOT START WITHOUT USER APPROVAL", and its first action is to wait for explicit approval. From there, Claude is instructed to read all relevant files identified in earlier phases and build according to the chosen architecture. It should follow the codebase's conventions strictly, write clean, well-documented code, and update its todos as it progresses.